**`BrowserRefTarget` (Claude Messages API browser toolset)**

`BrowserRefTarget` is the type that identifies a page element by reference in the Claude Messages API browser toolset. The reference comes from an earlier `read_page` or `find` result. It is scoped to the tab that produced it, and it becomes stale after navigation or a major re-render of the page. The object has `type: "ref"` and a `ref` string:

```json
{"type": "ref", "ref": "ref_7"}
```